Right after Claude pulls rows from the database, an analytics agent for an online shop should prompt it to state which date range it queried. The prompt matters for that one response only, and the developer doesn't want it lingering.

The Claude API offers a turn-scoped system message, a beta feature for instructions that Claude stops reading at the next user message. Set `clear_at` to `"next_user_message"`, send the beta header `mid-conversation-system-clear-at-2026-08-21`, and place the message after the user message that carries the `tool_result` blocks:

```json
{
  "role": "system",
  "clear_at": "next_user_message",
  "content": "State the date range you queried before you report totals."
}
```

On Claude Sonnet 5.5, don't send one after every tool result, because that model can ignore instructions that arrive that way as a prompt injection. Leave the message in `messages` on later requests.